**There's one Claude feature my design depends on. What's the quickest way to confirm it's supported on my Google Cloud setup?**

Go to that feature's own page, which you can find from the Features overview on Claude Platform, and read its **Availability** section. It names every offering that supports the feature, so look for the exact one you use: Claude Models on Google Cloud (Anthropic managed) or Claude Models on Google Cloud (Google managed). Read the part in parentheses carefully, since the two names are otherwise identical and each offering is named individually.

If you want the broader picture instead of a single feature, the page for each of the two offerings also has a section on feature support.